`sudo install` writes a new connect token to `data/connect-token` on a Docker Compose install of a Claude Enterprise MCP tunnel, with mode `0400` and with owner and group `65532`. Run this from the install's deployment directory when replacing a leaked token:

```bash
(
  sudo -v && printf 'Connect token: ' && read -rs TOKEN; echo
  [ -n "$TOKEN" ] && printf %s "$TOKEN" |
    sudo install -m 0400 -o 65532 -g 65532 /dev/stdin data/connect-token &&
    sudo ls -l data/connect-token
)
```

The final listing should show the current time and a size above zero.